The Monte Carlo MCP server, which its Claude marketplace listing says gives Claude direct access to a user's data & AI observability platform, includes tools for searching and for looking at tables and queries. MCP stands for Model Context Protocol. The tools in this group include:

```
search
getTable
getQueriesForTable
getQueryData
```

These four appear together in the listing's tool list, after the alert tools.